**Q: We run on more than one cloud. Does the Anthropic PHP SDK have one client with a "provider" switch, or do I pick something different for each?**

You pick a different class for each platform. The Anthropic PHP SDK ships a dedicated client for every cloud platform that it supports:

| Platform | Class |
|---|---|
| Claude Models on Google Cloud (Google managed) | `Anthropic\Vertex\Client` |
| Claude Models on Google Cloud (Anthropic managed), beta | `Anthropic\GoogleCloud\Client` |
| Amazon Bedrock (`bedrock-mantle`) | `Anthropic\Bedrock\MantleClient` |
| Amazon Bedrock (`bedrock-runtime`, the `InvokeModel` API) | `Anthropic\Bedrock\Client` |
| Claude Platform on AWS, beta | `Anthropic\Aws\Client` |
| Microsoft Foundry | `Anthropic\Foundry\Client` |

Google Cloud has two clients, depending on who manages the offering. Bedrock also has two, and Claude Platform on AWS has its own class apart from both Bedrock clients.